Before recommending an AI tool to faculty, a pharmacy school's research dean wants to hear what working scientists got out of it. Anthropic's page for the Claude Team plan for scientists quotes several researchers, and two accounts are close to her field.

One researcher said: "We have taken data harmonization projects and standards development efforts that would have taken a decade to complete and realized them in months." Another, working in medicinal chemistry, said Claude pulls structure-activity trends out of dense SAR (structure-activity relationship) tables and can read chemistry from images into SMILES, a text notation for molecules, and reaction steps. That group also built a medicinal chemistry agent using Claude. It reasons over structures, computed and predicted properties, and experimental data to flag liabilities and surface which series are worth advancing. Both are the researchers' own reports, as published by Anthropic.